**When I filter Claude organization rate limits with `model=` in Python, do I get a single object back? Wondering if my loop has to change.**

Keep the loop. With the Python SDK, the filtered result from the Rate Limits API is iterated exactly like the unfiltered list. The filter only narrows it to the entry that contains your model:

```python
import anthropic

client = anthropic.Anthropic()

rate_limits = client.organization.rate_limits.list(model="claude-opus-5-6")

for entry in rate_limits:
    models = f" ({', '.join(entry.models)})" if entry.models else ""
    print(f"{entry.group.type}{models}")
    for limit in entry.limits:
        print(f"  {limit.type}: {limit.value}")
```

`entry.group.type` gives the kind of rate limit group, `entry.models` lists the models sharing it, and each item in `entry.limits` has a `type` and a `value`. The default client reads your Admin API key from `ANTHROPIC_API_KEY`. A string that matches no group produces a 404 error.